"No such file or directory," the shell answers when a developer of a veterinary appointment app types the sign-in command inside his project folder. He wants to reach the team's self-hosted Claude Managed Agents server as himself.

The login is run from the top of the extracted archive, so he changes to that directory and passes the server's URL:

```bash
./cma-server-admin login https://cma.example.com
```

The URL has a rule. It must start with `https://`, and plain `http://` is allowed for three hosts only: `localhost`, `127.0.0.1` and `::1`. An `http://` address on any other host doesn't qualify.

This works once an administrator has registered an application in the identity provider and added it to the server's settings file. If that application uses a redirect URI other than `http://127.0.0.1/callback`, the developer adds the matching `-listen` flag to the command.